**The grader as sole holder of ground truth**

In an eval of a Claude-powered app, the grader is the component that scores outputs, and it is the only place where ground truth should live. Ground truth here means reference answers, rubrics and expected outputs. The Claude model under test must have no path to that material, and the barrier has to come from how the eval is built. A prompt line such as "don't look at the answers" leaves the material reachable, so it does not count as a defense.